Tomás runs programming workshops and has a short demonstration script he would like to contribute to the Anthropic SDK for Python. He needs to know where it belongs and how to make it runnable on its own.

In anthropics/anthropic-sdk-python, files in the `examples/` directory can be freely edited or added to, because the generator that produces most of the SDK's code does not modify them. CONTRIBUTING.md shows the example placed at `examples/<your-example>.py`, with a shebang line that runs it through `uv`, the repository's dependency manager:

```py
#!/usr/bin/env -S uv run python
```

Tomás then makes the file executable and runs it against the API:

```sh
$ chmod +x examples/<your-example>.py
$ ./examples/<your-example>.py
```

He replaces `<your-example>` with his script's name in each command.